**Which piece of my app is responsible for browser use results, and what must each result include?**

That piece is called the executor: the part of your application that drives the browser and produces tool results for Claude's browser use tool (`browser_toolset_20260801`). After it runs the calls, your next request carries a `user` message with one `tool_result` for each `tool_use` block:

```json
{
  "type": "tool_result",
  "tool_use_id": "toolu_01NRLabsLyVHZPKxbKvkfSMn",
  "toolset_name": "browser",
  "content": [
    { "type": "text", "text": "Navigated to https://example.com/docs" }
  ]
}
```

The `tool_use_id` matches the result to its call. The field that's easy to overlook is `toolset_name`, which you echo on every result, not just the first.